**Can a gateway confirm a request came from Claude Code?**

It cannot. Fields such as `User-Agent` are useful for routing decisions or metrics, but any client can set them, so they prove nothing about origin. Sign-in doesn't settle it either: because Claude Code carries no client ID or secret, the gateway can't check which program is authenticating. What does get established is the person who approved the sign-in, and that developer identity, rather than the program, is what a Claude apps gateway sign-in token represents.